**Wrong IDs that break CMEK verification on AWS KMS**

Two identifier mistakes in an AWS KMS key policy make Anthropic's check of a customer-managed encryption key (CMEK) fail. One is a wrong Anthropic organization ID, such as a value that still begins with `org_`; only the UUID belongs there, in the condition named `org_uuid`. The other is leaving out a workspace that uses the key. Where the policy restricts access by workspace compartment ID, every attached workspace's ID has to appear in that `compartment_uuid` condition.